Ines, a translator, wants Claude's memory left on for her daily work, but she has no interest in a write-up of her habits and assumed one was being produced every month anyway.

Claude's monthly recap (Reflect), offered on Free, Pro, Max and Ultra plans, doesn't work that way. Even with memory enabled, the recap is generated only when you open it. If Ines never opens it, Claude doesn't create a recap for her, so she can keep memory on and leave the page alone.

Should she become curious later, opening it is what triggers generation. On the web or Claude Desktop she goes to **Settings > Wellbeing** and selects "View" under **Reflect**, or visits the **Settings > Reflect** page in the older Settings layout.